Three people at a neighborhood hackathon want to build a tool-lending app that uses the Claude API to describe donated drills and ladders from short notes. Each pays for some Claude subscription, and they go around the table asking whose plan might cover programmatic use.

The plans to look for are Claude Max, Claude Ultra, and Claude Team. These three include monthly API credits. Whoever holds one of them claims the included credits in order to use them for Claude API calls. If nobody at the table has a Max, Ultra, or Team plan, the group buys credits instead, on the Billing page of the Claude Console at `platform.claude.com/spending/billing`, with a minimum purchase of $5 USD. The Claude API has no free tier to fall back on.